A strict enum that throws on unknown input is a poor fit for parsing responses from the beta Claude Tag API (Claude Enterprise organizations only). New values can appear at any time for a domain entry's action, a credential's authentication, a Bundle target, a setting's source, a reply mode or a guest policy. In each of these the open-ended field is `type`, and an unfamiliar value there should be accepted as a plain string.